**My rule of thumb is that when the server's error message names a fix, I apply it. Any exception while downgrading self-hosted Claude Managed Agents?**

There is one if you use workload authorization grants (beta). Before the rollback you save the API's record of each active `wag` credential, the vault credential that has your server obtain a per-agent OAuth token for an MCP server. For every credential on that saved list, ignore an error that says to delete it. The credential stays where it is, and its vault stays too.

Deleting has a cost: when a `wag` credential or its vault is deleted or archived, running sessions call the MCP server with another credential or none.